**Checking a mod's files before opening a session**

A Claude Code mod may have a bad manifest or a module that Claude Code is unable to read, and either can be found from the shell with no session running. The tool for this is `claude plugin validate`, given the mod's directory as its argument. For a mod kept in a folder named `first-mod`, the call looks like this:

```bash
claude plugin validate ./first-mod
```

Its job is to examine what Claude Code reads from those files.